**`EMAIL_PASSWORD` for Gmail in the Email Agent Demo**

`EMAIL_PASSWORD` is the variable in the `.env` environment file that holds the email password for Anthropic's Email Agent Demo, a local-only sample client built on Claude and the Claude Code SDK. When the demo connects to Gmail over IMAP, the value must be a Gmail App Password, a separate 16-character password that Google generates. The regular Google account password does not belong there.

```env
EMAIL_PASSWORD=your-16-char-app-password  # NOT your regular password!
```